**What does superpass-passport do, and when is it meant to be used?**

The superpass-passport component is one part of the Superpass plugin in the Claude marketplace. It answers two questions: where the chip is in a passport or ID card, and how to hold an iPhone to read it. Its answers come from Superpass's research. The component's description says to use it when a person asks where the chip is in their passport or ID card. Someone who asks where the chip in their ID card is located, for example, matches the use that the description names.